**Who can turn on auto-update for a Claude Code marketplace**

Owners of a plugin marketplace often want their users to receive new releases automatically. That choice can't be written into `marketplace.json`, the catalog file the owner publishes. In Claude Code it rests with two other parties. Each user can enable it individually by running `/plugin` and going to **Marketplaces**. Alternatively, an admin can make the decision in managed settings, using the setting named `autoUpdate`.